**Why Standard and Premium disappear from billing**

Someone reviewing charges for a Claude Enterprise organization will stop seeing Standard and Premium as seat names once Anthropic has migrated the org. On migration day all seats of both types are converted to one seat type, and no admin action is required to trigger the change. It remains the same organization and the same account. From then on, billing line items carry the name of the replacement seat type, which is "Claude Enterprise".